**Matching accounts across claude.ai and the Claude Console**

To test **Continue with Claude** for a connector and get it reviewed, one Claude account has to do two things: manage the connector's listing on claude.ai and be an Admin in the Console. Setup for this beta feature also calls for a homepage whose domain the developer can demonstrably control. The permission level that setup depends on is the Admin role in a Claude Console organization.